Class 7, date-window mismatch, is the class that the `data-consolidate` skill in Claude for Manufacturing checks before it reports any of its other mismatch classes. It arises when two joined exports cover different date ranges. According to the skill's reference, such a gap manufactures apparent mismatches across every key at once and explains most large mismatch counts. The skill's order of work is window overlap, then key shape, then genuine one-sided records.